**`/mnt/session/uploads` and `/mnt/session/outputs`**

These two sandbox directories are where a self-hosted Claude Managed Agents server copies files in and out as part of the Files API (preview). `/mnt/session/uploads` holds files attached as session resources, and they are read-only there. `/mnt/session/outputs` is for results: clients can download the files that an agent writes under it. The agent learns about the outputs directory from the server.